An analyst complains to Dmitri that the dashboard assistant kept offering an outdated tool for several minutes after the server announced a change. Dmitri checks his Model Context Protocol (MCP) client and sees that it received the message but waited for the stored copy's timer to run out.

Under the MCP specification version 2026-07-28, the message should win. When a relevant notification arrives while a cached response is still fresh according to its `ttlMs`, the notification invalidates that response, and it should be considered immediately stale. For a cached `tools/list` result, `notifications/tools/list_changed` is the signal. For a cached `resources/read` result, the relevant notification is `notifications/resources/updated` for that resource or for a sub-resource of it. Dmitri updates his handlers so that either notification marks the matching cache entry stale at once, and the client then fetches a new copy.